Two similar-looking secrets sat side by side in a print shop's notes, and the developer connecting Claude to the job-queue server stored the wrong one. The connection now fails with `HTTP 401 Unauthorized`.

For an MCP tunnel in Claude Enterprise, the tunnel client needs a connect token. When it logs this status, the developer checks the token's status on the tunnel's page, which an Owner opens from **Organization settings > Tunnels** in claude.ai, and then replaces the connect token.

One cleanup task remains. A setup token or another kind of key that was stored in the connect token's place stays valid after the swap. It should be revoked, but revoking it cuts off anything else that uses it. The developer therefore checks for other uses of that key first and revokes it afterward.